**The advisor nudge: what it is and when it is sent**

An advisor nudge is a brief user message that your application adds when using the advisor tool (type `advisor_20260301`, in beta on the Messages API with the `advisor-tool-2026-03-01` header). That tool lets a faster executor model consult a higher-intelligence advisor model mid-generation. The nudge targets a Haiku executor that finished its first assistant turn without calling the advisor. It goes into `messages` as an additional user message, ahead of the second assistant turn. Opus executors should not be nudged, since their pass rates fell slightly in Anthropic's testing.